The Open Targets integration is installed in Claude Code as a plugin, using two commands run in this order:

```
/plugin marketplace add anthropics/life-sciences
/plugin install open-targets@life-sciences
```

Claude Code must then be restarted. After the restart, the `/mcp` command verifies that the server is connected. The integration gives access to the Open Targets Platform for prioritizing drug targets.